**What an unsaved helper agent inherits**

When the agent running a Claude Managed Agents (beta) session defines a helper on the fly, that helper uses the running agent's MCP servers and tools. It has nowhere else to get them, since it was never saved and has no agent definition. A saved agent in the same session, such as a documentation specialist, works with the servers and tools declared in its own definition. The on-the-fly helper is called an inline agent, and the per-definition arrangement is described as MCP servers being agent-scoped.